Minutes are the wrong unit for planning around notifications of human access by Anthropic staff; business days are the right one. Up to 2 business days can pass between a person viewing an organization's covered content and the matching event arriving. SIEM alert rules and scheduled exports should therefore reach back across that whole period instead of assuming instant arrival. A poller that reads by `created_at` window should also overlap consecutive windows by at least 2 business days. This timing applies to the `anthropic_access` events that Access Transparency sends to the Compliance API Activity Feed.